**Q: My older integration sends a top-level `external_id` when creating Claude API user profiles. Where do customer details go now?**

They go in `external_user_details`, an optional object in the body of `POST /v1/user_profiles` that describes the entity as your platform states it. Its seven fields are all optional: `account_status`, `country`, `email_hash`, `entity_type`, `name_hash`, `onboarded_at` and `reference_id`.

```json
{
  "external_user_details": {
    "reference_id": "cust-4821",
    "country": "US"
  }
}
```

Check which beta header you send before switching. Under the legacy `user-profiles-2026-03-24` and `user-profiles-2026-08-18` beta headers, `external_user_details` is not accepted. Those versions take the top-level `external_id` instead, and `user-profiles-2026-08-18` also takes `external_user_onboarded_at`.